**Q: Checklist, please: what must already be true in our Anthropic organization before Azure Key Vault CMEK setup?**

Four things need to be in place before you set up customer-managed encryption keys (CMEK) with Azure Key Vault:

1. CMEK is turned on for your Anthropic organization.
2. The Compliance API is on.
3. Anthropic has approved your organization for Access Transparency.
4. You hold the right role. On Claude Platform that role is Organization Admin. On Claude Enterprise it is Owner or Primary Owner.

The third item is an approval that comes from Anthropic. These are organization-level requirements on the Claude side; your Azure permissions and vault settings are separate prerequisites, and each product also has its own preparation step.